**Q: If I tell Claude Fable 5 to quit rehashing things, won't I also stop it from reasoning carefully?**

Not with the anti-overplanning prompt for Claude Fable 5, which carves thinking blocks out explicitly. It forbids three habits: re-deriving facts the conversation has already established, re-litigating a decision the user has already made, and narrating, in user-facing messages, options the model will not pursue. The full wording:

```text
When you have enough information to act, act. Do not re-derive facts already established in the conversation, re-litigate a decision the user has already made, or narrate options you will not pursue in user-facing messages. If you are weighing a choice, give a recommendation, not an exhaustive survey. This does not apply to thinking blocks.
```

Keep that final sentence when you adapt the text. Use the prompt when ambiguous tasks lead to overplanning.